**Claude ignores one Slack thread. Which setting should I check?**

*Claude Tag answers in every other channel and thread, but one thread gets nothing. I've been digging through admin settings for an hour.*

You can stop looking there, since a setting isn't the cause. The reach of the silence tells you where to look. When an entire workspace or channel goes quiet, the reason is usually the app's authorization or its configuration. When only one thread is quiet and Claude replies everywhere else, either the thread is muted or Claude's session for that thread is stuck. Scan the thread for a notice from Claude first; one beginning `:mute: Claude is muted in this thread` means it is muted.